Pausing, on a self-hosted Claude Managed Agents server, interrupts an agent's running sessions and blocks new work, but it safeguards nothing for sessions that are terminated, archived, or deleted. Their `/workspace` volumes, which hold session files, can be lost at any time, pause or no pause. A coordinator, meaning an agent that uses the paused agent as a subagent, gets no protection either unless it was paused too. Copy any needed files before archiving a session.